**Isn't it cleaner to let a tool exception bubble up and stop the agent? That's my habit in Python scripts.**

Not in an async tool loop on the Claude Messages API, where slow calls get a `running` result first and their outcome later. One tool's error shouldn't end such a loop. Catch the error and answer that call with a `failed` result. The rule covers two situations: a quick tool that fails, and a slow tool that can't start.

The sample Python async tool loop already answers both with a `failed` result. If you began from a program in the tutorial "Build an async tool loop", in any of its languages, you have to write this handling for your own tools, because those programs leave it to you.